A principal investigator preparing for a design meeting wants to know how a generated protocol opens, so he can assign the early chapters to his co-investigators. Protocols produced by the clinical-trial-protocol skill in Anthropic's healthcare plugin (anthropics/healthcare) have 12 sections, and the first six carry these headers:

```
# 1. STATEMENT OF COMPLIANCE
# 2. PROTOCOL SUMMARY
# 3. INTRODUCTION AND STUDY RATIONALE
# 4. STUDY OBJECTIVES AND ENDPOINTS
# 5. STUDY DESIGN
# 6. STUDY POPULATION
```

All six come from Step 2 of the skill and are saved in `waypoints/02_protocol_foundation.md`. The skill's final step checks for these headers in the merged file. The investigator can send the endpoints question to whoever takes Section 4, the design to Section 5, and the population to Section 6.